After a 400 error on a request to start a Claude Managed Agents (beta) session with no MCP servers, check the tools that the session inherits from its agent. A leftover `mcp_toolset` that points at one of the agent's servers causes the rejection. Resolve it within a single create request: supply a complete replacement tool list without those toolset entries, keeping every other tool the session needs, and send `null` or an empty array for the servers. In the `agent_with_overrides` object, that means setting `tools` and `mcp_servers` together.